Engineers at a logistics software company use Claude Code and share data with Anthropic through the Development Partner Program. A colleague plans to change a safety setting on a single workspace in the same organization, the one meant for shippers' traffic, and expects the engineers' arrangement to be untouched.

It won't be. The setting is Enterprise Frontier Safeguards (EFS), and enabling it on a Claude Platform workspace turns off Anthropic Human Review, an Anthropic team's review of safety monitoring findings. Switching off Human Review stops Claude Code data sharing under the Development Partner Program across the entire organization, even though only one workspace changed.

A company offering EFS is also expected to keep customer traffic and its own internal use of Claude in different organizations. Splitting them into workspaces within one organization isn't sufficient.